Keeping an eye on how much context is left, what a session costs, which model is in use or which directory you are in is the job of a status line in Claude Code. You do not have to build one from nothing. Run `/statusline`, and Claude Code produces a custom line based on your shell's `.bashrc` or `.zshrc`. Those four items are examples; it can show other information too.